**Telling uncertain statements from asserted ones in clinic drafts**

A law student or supervising attorney reading an AI-assisted draft needs to know which statements are doubtful and which are asserted. Inline confidence markers serve that need: short labels written into the output, each telling the reader to verify, since marked text is not to be trusted as it stands. This marker system runs across the skills of Claude for Law School Clinics, which Anthropic publishes as the `legal-clinic` plugin in its claude-for-legal repository on GitHub.